The clinical-trial-protocol-skill, from Anthropic's anthropics/healthcare repository, loads its subskill files on demand. A subskill is the instruction file for one step of the workflow, and Claude is told: "Do NOT pre-read subskill files". Each one is to be loaded only when its step executes. The stated reason is that pre-reading all subskills wastes context and memory. The skill adds that its workflow automatically handles resuming from existing waypoints, the saved data files from earlier steps.